Cutting the time an application spends waiting on the Claude API calls for a measurement of where the wait occurs, and for trials of fixes that keep the answers as good as before. Claude Code can do both through the Claude API skill. The developer opens Claude Code and enters this command:

```
/claude-api latency-optimize
```